Which fingerprint do you compare and revoke on the wrong tunnel if the install's certificate authority (CA) was replaced partway through a Claude Enterprise MCP tunnel domain or ID fix? The old one. Write it down when you replace the CA that setup created, because steps 2 and 3 of the cleanup, the fingerprint comparison and the wrong-tunnel revocations, both rely on it. The trigger for this replacement is an Owner seeing the install's CA fingerprint revoked on the correct tunnel, under **Certificates**.